**An "approved" argument in Claude's call**

Imagine a deploy tool that marks a release as cleared because Claude's call says the tests passed, or because a fetched log contains the word "passed". That record proves nothing, since it was filled from Claude's output or from passed-on text. A pass should be entered by the test system itself, or by the person who approves. This rule applies to applications using async tools on the Claude Messages API, where a risky call can arrive while the check is still running.